Response times dropped after a developer capped reply length in her home-brewing assistant, but some instructions now stop mid-sentence. She had lowered `max_tokens` on her Claude API calls, and the API cuts a response off when it reaches that limit. She measured only speed and never looked at the answers.

Two resources pair latency reduction with protecting quality. The runnable Claude Cookbook notebook "latency optimization on the Claude API" builds a latency eval for a sample agent, applies one technique at a time, and checks that output quality stays above a threshold. The Claude API skill's command `/claude-api latency-optimize`, run in Claude Code, measures where an application waits for the Claude API and tests changes that shorten the wait without lowering output quality. The notebook teaches her the method on a sample agent, while the command measures her own application.